**Worked example: a recipe application goes through the EFS whole-application path**

A team runs a recipe application on Claude Platform and is setting up Enterprise Frontier Safeguards (EFS). The team holds its own key and bucket, and its answer to the question about end users is No. Those two facts mean that one user profile can cover the whole application, with the eligibility check and the eligibility mark both skipped. The application has no approved profile yet.

Organization setup comes first, as it hasn't been done. For the workspace step, the lead developer opens the Claude Console and creates the workspace with EFS on. In this run the Console asks about end users, and she chooses **No** with EFS selected. That answer creates or selects the profile, which is marked as non-promptable. She goes to the **User profiles** page, copies the ID, and waits for Anthropic's approval.

Meanwhile, a colleague updates the request code so that each request carries the copied ID in this header, where the placeholder stands for the real value:

```http
anthropic-user-profile-id: <USER_PROFILE_ID>
```

He routes all of those requests through the workspace with EFS on.

After approval arrives, the team holds back real traffic for one more step. They send a few test requests and open their bucket to check for new objects. The objects are there, so the team lets real traffic start.